Amazon S3 can act as customer-owned storage for Enterprise Frontier Safeguards (EFS), a beta offering that keeps workspace data in your bucket. You create three things in your own cloud account: the S3 bucket, an encryption key, and roles. The key's job is to encrypt the bucket. The roles are how Anthropic gets access to it.